**`resume` in `ClaudeAgentOptions`**

`resume` is the `ClaudeAgentOptions` parameter in the Python Claude Agent SDK that continues a disk-backed session. It takes the `session_id` that every run produces on `ResultMessage.session_id`: store that value, then pass `ClaudeAgentOptions(resume=session_id, ...)` on the next run. The transcript is on the local filesystem and not on Anthropic's servers, so it is durable across restarts but not across machines.

```python
# options: ClaudeAgentOptions
async with ClaudeSDKClient(options=options) as client:
    await client.query("Lunch with Acme, $47")
    turn1 = [m async for m in client.receive_response()]

session_id = turn1[-1].session_id  # store this for the next run
```